**Review comments on a draft plan for a Claude insurance chatbot**

A teammate submitted this plan for a car insurance support chatbot built on the Claude API: "1. Write one prompt that says 'help the customer.' 2. Launch. 3. Add quotes later." The reviewer left four comments.

**Comment 1: no ideal interaction.** Before building, outline how and when you expect a customer to interact with Claude. That outline helps determine the technical requirements of the solution. Consider writing the actual words of the exchange, since a real script shows the tone, response length and level of detail you want from Claude.

**Comment 2: "help the customer" hides many jobs.** A single support chat bundles question answering, information retrieval and taking action on requests. List every task Claude should perform, so that each one can be prompted for and evaluated, and so that you see the range of interactions your test cases must cover.

**Comment 3: where do coverage details come from?** To explain electric vehicle coverage, Claude needs that information in its context. This might mean a RAG (retrieval-augmented generation) integration is necessary, and the plan does not address the question.

**Comment 4: quoting is a multi-step task.** In the car insurance example from Anthropic's customer support guide, quotes come through tool use. Claude asks questions to determine quote eligibility and adjusts them to the customer's answers. It then sends a request to use the quote generation API tool with the information it collected. When the tool's response arrives, Claude synthesizes it into a natural reply that presents the quote. Each of those steps belongs on the task list from Comment 2.